Property assignments inside a `new() { ... }` initializer define a Claude Platform request in C#. One property picks Claude Opus 5.6, another sets the token maximum to 1024, and a third lists the user's text. The call has to be awaited to get the message. The method is `client.Messages.Create`, part of the Anthropic C# SDK, which comes from NuGet under the package name `Anthropic`.

```bash
dotnet add package Anthropic
```

```csharp
using Anthropic;
using Anthropic.Models.Messages;

var client = new AnthropicClient();
var message = await client.Messages.Create(new()
{
    Model = Model.ClaudeOpus5_6,
    MaxTokens = 1024,
    Messages = [new UserMessageParam { Content = "Describe a lighthouse in one line." }]
});
Console.WriteLine(message);
```